**Q: I'm spending more on one ad channel and leads cost more too, but I figure that's just scaling. Also, lots of leads are coming in and fewer are closing, so marketing must be the problem. Would Anthropic's growth-pulse skill agree?**

It would disagree on both counts. The growth-pulse skill in Anthropic's Small Business plugin gives Claude a reading for each pattern. Spend rising while cost per lead also rises means the channel is saturating, not scaling. Strong lead volume combined with a falling win rate, the rate at which deals are won, points at lead quality or response speed, not at marketing. By the skill's logic, the second problem calls for looking at who the leads are and how quickly they get a reply.